Live translation, the Claude feature for speaking in person with someone who uses another language, relies on the phone's own speaker and microphone. That holds even if headphones are connected to the phone. Both people share the one device, and Claude says each translation aloud in addition to showing it on screen. The feature is in beta on Pro, Max, and Ultra plans, in Claude for iOS (iPhone only) and Claude for Android.